The `instructions` entry in `sources` is the only list-valued source in the Claude Tag API (beta, Claude Enterprise organizations only). It names each level that contributes instruction text, broadest first, and it's empty if no level contributes any. A stored-values read can name only the channel or workspace being read. The list gives the order of the text but no boundaries between levels, so one level's text comes from reading that level's stored values. The Slack defaults' text is visible in claude.ai.